**Compiling a written policy into rules with Claude**

The Claude Cookbook guide "Content policy enforcement with Claude" is a Python notebook that builds a moderation pipeline around a policy written for people. Its sample policy, which is synthetic and is not compliance guidance, consists of numbered prose clauses such as "Every creative must clearly identify the advertiser." A deterministic rule engine cannot read prose, so Claude acts as a compiler. Each numbered clause has to become one or more machine-checkable JSON rules over the extraction schema, the list of typed fields pulled from the content. When the available fields cannot express a clause, the compiler is expected to state that openly and not drop the clause.

Three things go into the compiler prompt. The first is the extraction schema. The second is the context schema, which describes placement facts such as `state` and `channel`. The third is the rule-format spec, which contains six compilation rules. Among them are these:

- Keep scope (where a rule applies) separate from the violation (what is wrong).
- Compile a clause that lists several values into a single `in` rule, not into copies.
- Give each requirement in a clause its own rule.
- Try an operator on an existing field first, then a derived field that the model judges, and only then mark the clause uncompilable.
- Never invent fields.

The pipeline does not rely on the prompt alone. The function `pipeline.compile_policies` passes the compiled ruleset to `validate_document`, a static checker. Whatever problems the checker reports are returned to Claude in a fix-only turn, and the revised output is checked again. A hallucinated rule is therefore stopped by the validator before the rule engine sees it.